**Q: I'm new to running Claude Desktop through our company's LLM gateway. What is "MCP tool search", and why would the gateway care about it?**

MCP tool search changes how Claude Desktop on 3P (third-party deployments) handles the tools that MCP servers provide. Without it, every MCP tool schema is inlined into the context window. With it, schemas are loaded on demand.

Your gateway is involved because sessions in the Claude and Code tabs run on Claude Code, which sends its requests through the gateway. When tool search is on, those requests carry experimental headers and fields, and the gateway or provider has to accept them. Check this before rollout. Tool search is off by default on some deployments, such as Microsoft Foundry, so the starting state depends on your setup.